**Can a sync tool spot changed memories without downloading them all?**

*I'm mirroring a Claude API memory store to a local folder, and pulling every document's text on each run feels wasteful. Is there a lighter way?*

There is. Each memory object in the Claude API's beta memory stores has two fields that are always populated, whichever `view` the request uses: `content_size_bytes`, the size of the content in UTF-8 bytes, and `content_sha256`, a SHA-256 digest of that content.

The `view` query parameter affects only `content`: `basic` returns it as `null` and `full` returns the text. So a sync client can list with `view=basic`, the default for list operations, compare the size and hash against its local copies, and then fetch content just for the memories that differ.